**Q: I assumed the custom headers on our managed MCP server entry also go to the separate auth host I named under `oauth`. That host now returns 403. Is Claude Desktop dropping them?**

Yes. Claude Desktop 18.35363.0 or later sends an entry's `headers` and its `headersHelper` output only to the scheme, host, and port of the entry's `url`. Naming another server in `oauth` doesn't extend them to that server.

You can confirm this in `main.log` on the user's device: when another origin answers `401` or `403`, the log names the headers that were left out.

There are two fixes. Either move sign-in to the MCP server's own origin, or have the other origin accept sign-in requests without those headers.